**I pay for one of the lower Helium 10 tiers. That should be enough to use the Helium 10 plugin in Claude, right?**

No, a lower tier will not work. The Helium 10 plugin for Claude requires an active Helium 10 Diamond plan, and its marketplace listing says outright: "Lower-tier accounts are not supported." Two parts of that condition matter. The plan has to be Diamond, and it has to be active. If your subscription sits below Diamond, the plugin's keyword, ads, profit-and-loss, listing and inventory tools are not supported for your account. Check your plan level in Helium 10 before adding the plugin to Claude.